Anthropic emailed a warning to Amara's organization, yet the weekly summary she builds for her operations team doesn't mention it. Her script reads the wrong field from List Review Cases (`GET /v1/compliance/review/cases`), the beta Claude API endpoint that lists cases about flagged messages. Each case has two similarly named fields with different shapes:

```json
"enforcement_action": {
  "type": "refusal"
},
"enforcement_actions": [
  {
    "type": "refusal"
  }
]
```

The singular `enforcement_action` is deprecated. It is one object or null, and it never has a type other than `refusal`. The plural `enforcement_actions` is an array of typed objects, oldest first, and it also covers `warning_letter` and `organization_banned`. Amara should iterate over the array. Anthropic can add actions after sending a case, and an action stays in the list even if Anthropic lifts it.